On a small Linux workstation, Farah's C++ builds sometimes swallow all available RAM, and the whole coding session stalls. She has been watching a system monitor and killing compilers by hand.

Claude Code v2.1.233 or later can cap this on Linux and WSL. Set a size before launching:

```bash
export CLAUDE_CODE_TOOL_MEMORY_LIMIT=4G
claude
```

The cap covers commands from the Bash, PowerShell, and Monitor tools, so one runaway build can't take the memory the rest of the session needs. It is a single shared budget: all of the session's commands count against it together, not one by one. When they can't stay under it, the kernel kills a command. Version matters for Monitor: before v2.1.246, Monitor tool commands ran outside the cap.